A team responsible for a payments service inside a monorepo may want its deployment instructions available in its own directory and nowhere else. Anthropic used this case in May 2026 to show how Claude Code handles it: the team binds its deployment skill to the payments directory, and developers working in other areas never have it load automatically. This is possible because Claude Code skills can be scoped to specific paths.